# Decision guide: a plugin card appeared in a Claude Code cloud session

During a Claude Code session running in the cloud, a card may show up in the conversation naming one or more plugins beside an **Add** button. Claude is suggesting those plugins for the current task, and it can do so without being asked. Your options depend on what you want.

**You have no interest right now.** Leave the card alone. A response is optional, and the task proceeds whether or not you act.

**You want the plugin.** Select **Add**, keeping its scope in mind. The plugin is turned on for your claude.ai account and remains on after this session ends.

**You added one and changed your mind.** Open the added plugin from the card and select **Manage**, which leads to the plugin's page on claude.ai. Remove the plugin on that page.

**You want the suggestions to stop.** Write permission rules that deny two tools, `SearchPlugins` and `SuggestPluginInstall`. Where the rules go depends on the setup:

| Situation | Where to put the deny rules |
| :- | :- |
| The session reads the repository's `.claude/settings.json` | Commit them to that file under `permissions.deny` |
| Managed settings applying to the session set `allowManagedPermissionRulesOnly` | Put them in those managed settings, because the repository file's permission rules are ignored |
| Several repositories, or a cloud thread in a project | Check which settings reach that session first |

For the first case, the file contains:

```json
{
  "permissions": {
    "deny": ["SearchPlugins", "SuggestPluginInstall"]
  }
}
```